Marisol built a review checklist as a Claude Code mod, a plugin whose code draws a pane in the terminal. She saves the whole checklist as one value under one key in `$.store`, the storage that every local session running the mod shares. When she ticks "tests" in one terminal and "docs" in another, one tick sometimes vanishes, because each session writes back its own copy of the entire list.

Splitting the data fixes this case. In a Claude Code mod, `$.store.set` changes only the key it is given, so sessions that write different keys don't overwrite each other. Each checklist item gets its own key:

```javascript
// In the button for the tests item
onPress: async () => {
  await $.store.set('item-tests', 1)
}

// In the button for the docs item
onPress: async () => {
  await $.store.set('item-docs', 1)
}
```

Two sessions that change the same key can still race.